**How to recalculate a workbook with the xlsx skill's recalc.py**

Anthropic's xlsx skill makes recalculation mandatory whenever a file contains formulas. The reason is that `openpyxl` stores formulas as strings without cached values, meaning the stored results that many readers display. Until the file is recalculated, `pandas`, `load_workbook(data_only=True)` and most previewers see `None` in every formula cell.

1. Start small. Write 2–3 formulas and check that they pull the values you expect before you build out a grid.

2. Run the script, whose path is relative to the skill's directory. The optional second argument is a timeout in seconds.

```bash
python scripts/recalc.py output.xlsx [timeout_seconds]   # default 30
```

LibreOffice does its computing on a copy of the workbook, and only the formulas' values go into your file.

3. Read the JSON that comes back. The `status` field is either `success` or `errors_found`, and `total_formulas` and `total_errors` give counts. The `error_summary` names at most 100 cells for each error type, and `locations_truncated` says how many it withheld. Trust `total_errors` rather than the length of the list.

4. Fix what the summary names and run the script again.

5. Keep in mind what `success` establishes. The skill warns that a green recalc proves that formulas evaluate, not that they are right. A range that is off by one, or a reference to the wrong row, produces an error-free file with wrong numbers, which is why the check in step 1 comes before the full grid.